**Q: Where does `ip-legal` save my setup answers, and how do I change them?**

The claude-for-legal IP Counsel Plugin writes what it learns in its cold-start interview, the first-run setup conversation, to this file:

```
~/.claude/plugins/config/claude-for-legal/ip-legal/CLAUDE.md
```

The file is a practice profile written in plain English, and every other skill in the plugin reads it before doing anything. To change something, you edit that document rather than a config file. The profile is what lets the plugin work from your own enforcement posture, portfolio and approval matrix instead of generic ones, so a correction there is seen by the skills that read it.